**I have 10,000 product descriptions to rewrite and no deadline. Should I push them through Claude Managed Agents to get the batch rate?**

That route won't earn the discount. A Claude Managed Agents session is stateful and interactive by design, so there is no batch mode for it, and the Batch API discount never applies to session tokens, however relaxed your deadline is. You would also pay session runtime at $0.08 USD per session-hour of `running` time.

For work that isn't time-sensitive, like your rewrites, the cost-saving option on the Claude API is the Batch API, used outside Managed Agents sessions. Its discount can be combined with prompt caching discounts, which helps if every description is sent with the same repeated instructions.